The `--dangerously-skip-permissions` flag makes Claude Code act without asking you first, although the actions that no mode auto-approves still apply. With no prompts to catch mistakes, the isolation boundary is what protects your system. Always run these sessions inside a container, a VM, or the sandbox runtime (a beta research preview), so that file tools, MCP servers, and hooks are also inside the boundary. The built-in sandboxed Bash tool alone is not sufficient, since it constrains only shell commands.